One exclamation mark per email is the ceiling, and none is also acceptable. "Mistakes were made" is out because its passive voice dodges ownership, and so is blaming another team, system or process. Buzzwords like "paradigm shift", "leverage" and "synergy" are excluded, along with hedging that weakens confidence and CC lines that include people with no need to be there. These prohibitions are style rules of `/draft-response`, the customer-reply skill in Anthropic's customer-support plugin.